The `-G` flag, paired with `-d 'date=2026-09-01'`, is how the curl request for the Claude API's Get Artifact Activity endpoint supplies its date. Used together, they send `date` as a query parameter on a GET request to `/v1/organizations/analytics/artifacts`. The value is a UTC day in YYYY-MM-DD format, no earlier than 2026-01-01.

```bash
curl -G https://api.anthropic.com/v1/organizations/analytics/artifacts \
    -H 'anthropic-version: 2026-10-21' \
    -H "Authorization: Bearer $ANTHROPIC_API_KEY" \
    -d 'date=2026-09-01'
```